`oauth.omitResource` is a boolean in a `managedMcpServers` entry of Claude Desktop on 3P. It stops sign-in to that MCP server from sending the OAuth `resource` parameter and is meant only for identity providers that reject the parameter. With Entra ID, `oauth.scope` must then be written in full:

```json
"oauth": {
  "clientId": "<client-id>",
  "tenantId": "<tenant-id>",
  "scope": "api://<app-id>/<scope>",
  "omitResource": true
}
```

Once the parameter is gone, `scope` alone says which API the token is for, so it has to name this server's own app. A scope for another app is accepted, and the server then receives a token meant for that other app.